**Q: How long can the description in an Agent Skills SKILL.md be, and does it matter what I write there? I was going to leave it blank for now.**

You can't leave it blank. The `description` field is required in `SKILL.md` frontmatter, must be non-empty, and must be 1-1024 characters long.

Its content matters too. An Agent Skills description should cover two things: what the skill does and when to use it. It should also include specific keywords that help agents identify the tasks the skill is relevant to. This short example covers both parts:

```yaml
description: Extract PDF text, fill forms, merge files. Use when handling PDFs.
```

The first sentence names the functions, and the second sentence states when the skill applies.